**Keyless Okta auth for a workload calling the Claude API: what do I register with Okta, and is a secret still allowed?**

Register your workload's public JWK. In the Okta service app's client authentication settings, select **Public key / Private key**, the option for `private_key_jwt`. The workload then signs a client assertion JWT with the app's private key when it requests a token, so you store no shared secret. This is the typical choice for Workload Identity Federation, where the resulting Okta JWT is exchanged with Anthropic for a short-lived access token.

A client secret remains an accepted alternative, on the condition that your environment can store one securely. Whichever method you pick, make sure it follows your company's guidance and security practices.